After running `/tech-debt` from the Engineering plugin in Claude Cowork, staff engineer Mei spent some time correcting the sprint retro draft. She explained which items were mere status updates and how her team words its themes. She doesn't want to give the same feedback next sprint.

A plugin skill in Claude Cowork is a starting point. Mei can customize it with her own practices and expertise, or save what she has done as a skill of her own. In the same task, she can send a prompt like this:

```
Make what we've done in this task so far into a skill, or edit the /tech-debt skill with my feedback.
```

It takes a few minutes of conversation, and the skill runs with her standards from then on.